**What comes back after uploading a skill version**

After a successful `POST /v1/skills/{skill_id}/versions` call to the Claude API, the response body holds `id`, `name`, `description` and `skill_id`, along with a `created_at` value such as `2024-10-30T23:58:27.427722Z` that records in ISO 8601 format when the skill was created. Its `type` never varies and reads `"skill_version"`. Together these fields form the `SkillVersion` object, the return value of Create Skill Version.